Chat deletion under Claude Enterprise custom data retention covers all chats that reach the end of their retention period, including chats within projects, along with any artifacts inside those chats. The deletion is permanent, and the data cannot be recovered. A chat's period starts at its last message, and a custom period set for projects supersedes the custom period set for chats.